**Q: Our admin turned the IP allowlist on, yet the Compliance API reports `ip_allowlist_enabled` as `false`. Bug?**

Check whether the allowlist has any active range. The effective organization settings endpoint (`GET /v1/compliance/organizations/{org_uuid}/settings`) reports what is enforced, not what was last stored. `ip_allowlist_enabled` is `true` only when the allowlist is on and contains at least one active range.

Other rows follow the same logic. `sso_provisioning_mode` shows a configured SCIM mode (SCIM is System for Cross-domain Identity Management) only while directory sync is enabled. `code_execution_network_egress_enabled` reads `false` any time code execution is off, whatever was saved for it.